**`allowAgentAnnotation` and `allowCustomerAnnotation`**

`allowAgentAnnotation` and `allowCustomerAnnotation` are two Zoom Cobrowse SDK settings used in the Form Completion Assistant quick start, which belongs to the Zoom plugin in Anthropic's knowledge-work-plugins repository. The quick start sets the first to `true`, so the support agent can highlight fields on the form, and sets the second to `false`.

```javascript
const settings = {
  allowAgentAnnotation: true,     // Agent can highlight fields
  allowCustomerAnnotation: false,
  piiMask: {
    maskType: "custom_input",
    maskCssSelectors: ".pii-mask"  // Hide sensitive fields
  }
};
```